**Q: How much does the voice-clone route really cost me in QuickDesign compared with just giving Seedance a reference clip?**

By the figures in the QuickDesign skill's voice-continuity reference, about twice as much. A pipeline of voice cloning, text-to-speech (TTS) and lipsync wastes about 330 credits per video. It is also slower, at about 12-15 minutes of wall time versus about 6-8 minutes for the `audio_urls` approach, where Seedance 2.0 R2V (reference-to-video) takes segment 1's audio as a voice reference through the CLI's `--reference-audio` flag. The reference puts the cost of that approach at roughly N times one R2V generation for N segments, with no extra orchestration.